Variant B of a Claude app's prompt edges out the current best by a margin that eval noise alone could produce. Variant C, tried next, does no better than the current best at all. Neither has won by more than the noise band, and they came back to back, so prompt editing ends and the incumbent prompt stays. This is the prompt-round stopping rule of an eval-driven cost-reduction search: two consecutive variants failing to beat the incumbent beyond the noise band.